**`write:claude_tag`: the extra scope for applying changes**

`write:claude_tag` is the scope that lets an Enterprise Admin API key apply Claude Tag changes through Anthropic's Terraform provider. It is added on top of `read:claude_tag`, which the key needs in every case. The provider reads this key from `ANTHROPIC_API_KEY`. Claude Tag manages Claude's behavior in Slack, and its API is a beta that is available only to Claude Enterprise organizations.